**Troubleshooting: missing features or lost access in Claude for Education**

This entry covers accounts on Claude for Education, the Anthropic product in which your account is linked to your university's partnership.

**Symptom: a Claude service or feature is not available in your account.**
Possible cause: your university's organization decides which Claude services and features you can use in a Claude for Education account, and it may choose to limit certain functionality. A missing feature can therefore reflect a university decision.
What to do: ask your university's administrator or administrators whether the feature has been limited.

**Symptom: you can no longer get into the account.**
Possible cause: the Primary Owner, the role your university designates to manage Claude for Education accounts, can remove a user's access if necessary.
What to do: contact your university's administrator(s) to ask about your access.

**Symptom: you are unsure whether a particular use of Claude is acceptable at your university.**
Possible cause: a university may set its own internal policies on how Claude for Education is used.
What to do: read your university's policies for guidance.

**Anything else about the account.**
Anthropic encourages users with questions about a Claude for Education plan account to take them to their university's administrator(s).